Kwame coordinates several Claude Code conversations on a mobile app, and they pass notes to one another. One task's row says it needs him, yet its text still describes the earlier work, so he can't tell what is waiting or who sent it.

He is looking at agent view (`claude agents`, research preview), and the task is a background session holding a cross-session message, a message from another session, for his approval. Before Claude Code v2.1.257, such a row moved to the `Needs input` group but kept its previous text, so nothing on the screen named the message or its sender. Version 2.1.257 made the row show `approve message from` along with the sender's address and the name the sender claims. On that release or later, Kwame can see from the list which session is asking. The displayed name is the sender's own claim, shown alongside the address.